An equity-analysis dashboard configures all of its cached content to last an hour. Looking through usage logs, the developer finds short-lived five-minute writes anyway, and they appear on requests where Claude searched the web or ran code. She suspects a bug in her request builder.

The writes come from the Claude API. When a request has at least one `cache_control` marker and the model uses a server tool such as web search, web fetch or code execution, the API automatically adds a cache breakpoint on the server tool result before the next iteration of the agentic loop. That breakpoint always uses the default 5-minute TTL (time to live), independent of any TTL on her own markers.

In the response `usage`, these writes appear under `cache_creation.ephemeral_5m_input_tokens`. Tokens can show up there even when every `cache_control` she sets uses a 1-hour TTL, so her code needs no fix.